**Our Claude calls started returning errors, and they go through a Google service. Should I open a Google case?**

*Bit of background: we're on Claude Models on Google Cloud (Anthropic managed), our project has `claude.googleapis.com` enabled, and nothing changed on our account or billing. Given the service name, I figured Google would be the one to debug it.*

Take this one to Anthropic Support: https://support.claude.com/en/articles/9015913-how-to-get-support. The `claude.googleapis.com` service serves the API for your project, but Anthropic runs the Claude API behind this offering and supports Claude itself. That scope includes API errors like yours, questions about the models, and rate limits. If the cause turns out to be your Google Cloud account, access, or billing, that part belongs to Google Cloud Support instead.